**Domain-specific and fine-tuned embedding models**

Teams working in an industry such as finance or healthcare can get embedding models (models that turn text into numerical vectors) customized for that domain, and a company can also have a model fine-tuned for it. Both options are listed in Anthropic's Claude Cookbooks embeddings guide, which also characterizes the provider's embedding models as state of the art. The provider it credits with all of this is Voyage AI.